**`xhigh` and `max` effort call for `max_tokens` of 64k or more**

`xhigh` and `max` are levels of the effort parameter, which controls how deeply Claude reasons about each step. When either is combined with a task budget (the beta advisory loop-wide token allowance in the Claude Messages API, header `task-budgets-2026-03-13`), set `max_tokens` to at least 64k. That value is the hard per-request cap, and 64k gives Claude room to think and act within each request.

```json
{
  "model": "claude-opus-5-6",
  "max_tokens": 128000,
  "output_config": {
    "effort": "xhigh",
    "task_budget": {"type": "tokens", "total": 200000}
  }
}
```